**Isn't deleting the local credentials optional once a Claude Enterprise MCP tunnel is archived? Ours ran on Docker Compose, and we also keep a backup.**

It's a required step, and it applies to every install. The purpose is to keep a new install from using the old certificate authority (CA) again.

On Docker Compose, delete the install's `data/` directory and spell out its full path, which protects any other directories named `data`:

```bash
sudo rm -r /path/to/mcp-tunnel/data
```

Replace the path with that of your install's deployment directory. As for the backup, delete it when no install uses that CA anymore.